Naming a specific person in a query calls for a search that spans every connected source. Claude is told to look for that individual's messages, their docs, and mentions of them, without confining the search to one tool such as email. The instruction is one of the closing notes of the search skill in the enterprise-search plugin, which Anthropic keeps in its anthropics/knowledge-work-plugins repository on GitHub.